Lucía, a backend developer at a publishing house, reaches Claude through Google Cloud (Anthropic managed). Her task is to change the path of the collector that receives Claude's spans. She knows the Claude API path for the operation but not how to fit it under Google's hostname.

The operation is Update a Telemetry Destination; a telemetry destination is an OTLP/HTTP endpoint that receives OpenTelemetry spans. On Google Cloud (Anthropic managed), the POST goes to:

```
https://claude.googleapis.com/v1/projects/$ANTHROPIC_GOOGLE_CLOUD_PROJECT/locations/global/claudeOrganization/invoke/v1/organizations/telemetry_destinations/$DESTINATION_ID
```

The URL names her project, then the location, which is `global`, then the segment `claudeOrganization/invoke`. The ordinary Claude API path, `/v1/organizations/telemetry_destinations/$DESTINATION_ID`, follows that segment, so `v1` appears twice. Lucía sends the new `endpoint_url` in the body. A change of the path alone keeps the destination's registered headers, while a change of hostname or port removes them.